At the end of his email summary, a catering owner standing in a busy kitchen needs a decision he can make in a few seconds. The inbox-manager skill in Anthropic's Small Business plugin closes its digest, the short summary of the owner's inbox, with an approval prompt about the replies Claude has drafted. The skill defines it as one question with two ways to answer, and says explicitly "Not three." The owner can send all the drafts or review them one at a time. In the skill's worked example, where eleven replies are waiting, the prompt reads:

```
Send all 11 drafts, or review them one at a time?
```